The on-call engineer for a nightly data-cleaning pipeline keeps getting paged at 3 a.m., only to find that the job finished properly. The alert rule fires whenever the agent's session is reported as over.

The pipeline uses Claude Managed Agents, and the rule listens for `session.status_terminated`. That event means that the session ended and is irreversibly unusable. It fires on completion as well as on error, so by itself it does not show that anything failed.

Two changes follow. The client should treat `session.status_terminated` as the point where it stops using that session, and do further work in another one. The alert should stop equating termination with failure. Errors during processing are reported by their own event, `session.error`, which is the more relevant input to a paging rule.